The hostname `aws-external-anthropic.{region}.api.aws` appears in the Claude Platform on AWS base URL and is also the service's private DNS name. It is a different string from the AWS PrivateLink endpoint service name, `com.amazonaws.{region}.aws-external-anthropic`. When private DNS is enabled on the interface VPC endpoint, the hostname resolves to that endpoint inside the VPC, and SDK clients and cURL requests keep their base URL.